At a veterinary clinic chain, the appointment-reminder agent went quiet overnight, and no employee had touched it. The practice's developer, who created the agent but isn't an administrator, wants it running before the phones open.

The agent runs on a self-hosted Claude Managed Agents server, and risk detection on that server paused it automatically. A pause interrupts an agent's running sessions and refuses new work. Only an administrator can lift an automatic pause, so the creator has to hand this over. The administrator can use the server's console, where unpausing appears under the name **Resume**, or send `POST /v1/agents/{agent_id}/unpause` to `$ANTHROPIC_BASE_URL`.

Resuming may not be the end of it. The next risk detection check can pause the agent again, so the developer should watch the agent's status after it comes back.